**Does Anthropic's knowledge-work-plugins repo have anything on connecting a Zoom virtual agent to an Android app?**

Yes. The partner-built Zoom plugin, at `partner-built/zoom-plugin` in that repository, is a Claude plugin for planning, building and debugging Zoom integrations. Its `virtual-agent` skill contains an Android example file, `android/examples/js-bridge-patterns.md`, titled "Android JS Bridge Patterns".

Three patterns appear in the file. The first injects a native bridge, which gives JavaScript on the page handlers that call `AndroidExit` and `AndroidCommon`. The second relays support handoffs to `AndroidHandoff`. The third is URL governance, meaning the rules for where links open. Kotlin code illustrates the first two patterns, while URL governance is given as two short guidelines.